**Preparing Atlas for the fraud-review agent**

Getting MongoDB Atlas ready for Anthropic's fraud-review agent on Claude Managed Agents involves several steps. The collection has to be seeded with data, and both vector and Atlas Search indexes have to be created. Creation alone is not the end of the job, since the setup then waits for the indexes to become queryable and synced, and it includes a preflight as well. In the claude-cookbooks repository, all of these steps are handled by `tools.py` in the `managed_agents/mongodb_on_cma` package.